**Glossary for Claude Models on Google Cloud**

**Anthropic managed.** The short label for Claude Models on Google Cloud (Anthropic managed). In this offering the operator is Anthropic, which runs the Claude API for your Google Cloud project and controls the rate limits.

**Google managed.** The short label for Claude Models on Google Cloud (Google managed). Here Google runs the Claude models, and rate limits are in the hands of Google Cloud.

**Agent Platform.** The Google Cloud product that the Google managed offering belongs to. Before using that offering, you enable the Agent Platform API, `aiplatform.googleapis.com`, on the project and grant Agent Platform IAM roles. Charges for the offering are recorded as Agent Platform usage, billed by Google Cloud.

**Model Garden.** The place in the Google Cloud console where the Google managed offering shows up, listed as Claude models. The Google Cloud console is also that offering's management console.

**Anthropic organization.** With the Anthropic managed offering, your project receives a new one. The Google managed offering has none.

**Application Default Credentials.** One kind of Google Cloud credential. Both offerings accept Google Cloud credentials, this kind included. Authenticating is a separate matter from being allowed in: each offering has its own IAM roles, so a grant for one does not stand in for a grant for the other.

**Google Cloud Marketplace.** The billing channel of the Anthropic managed offering.

**Google Cloud bill.** The document where charges for either offering end up. The routes differ (Marketplace for Anthropic managed, Agent Platform usage for Google managed), but the destination is shared.